Tomasz is building an internal archive tool. He notices that a chat message record names an attached piece of generated content in its `artifacts` field, yet nothing matching it appears when he pages through his full listing. He has started searching by title, without success.

His listing comes from `GET /v1/compliance/apps/code/artifacts`, the List Code Artifacts endpoint of the Claude Compliance API. Artifacts that appear in a chat message's `artifacts` field are a separate resource, and this endpoint does not return them, so no amount of paging will surface them.

To fetch one, Tomasz uses a different path that takes an Artifact version ID:

```
GET /v1/compliance/apps/artifacts/{artifact_version_id}/content
```

His tool therefore needs two routes: the listing endpoint for Artifacts owned by organizations under the parent, and this content download for Artifacts referenced in chat messages.